`skills-ref` is the reference library for validating Agent Skills, found in the `agentskills/agentskills` repository on GitHub. Its `validate` command takes the path of a skill directory:

```bash
skills-ref validate ./my-skill
```

The command checks that the `SKILL.md` frontmatter, the YAML block at the top of the file, is valid and follows all naming conventions.